**Q: I skipped the tax ID part when I set up our Claude Console organization. Is it too late now? I assumed it could only go in at sign-up.**

It isn't too late. A Claude Console organization has two points where a tax or VAT ID can be entered. The first is during sign-up, where an optional field appears if the address you give is eligible for tax purposes, so whether you see it depends on your location. The second is any time after the organization exists: log in to your API Console account, open the Organization page at platform.claude.com/settings/organization, enter the ID, and click "Save changes". That same page is where you change an ID you entered earlier.